`ant beta:worker` has two commands associated with self-hosted sandboxes in Claude Managed Agents, `poll` and `run`:

```
ant beta:worker poll
ant beta:worker run
```

They are part of `ant`, the Anthropic CLI, which exposes every API resource as a subcommand. Self-hosted sandboxes additionally support webhook-driven wake. They support memory stores as well, and the names connected with those are `ANTHROPIC_WORK_SECRET`, `memory_sync_interval` and `memory_sync_deletions`.